**For a diff tool, I need the text of many memory revisions. One retrieve call per revision, or can the list carry it?**

The list can carry it, provided you ask. In Claude Managed Agents memory stores (public beta), `memory_versions.list` returns metadata only by default, so the `content` of each version, the immutable snapshot made at every change, is left out. Passing `view="full"` includes it. With the Python SDK, where `store` and `mem` are your store and memory objects:

```python
for v in client.beta.memory_stores.memory_versions.list(
    store.id, memory_id=mem.id, view="full"
):
    print(v.id, v.operation, v.content)
```

Two properties matter for diffing. Results are paginated, and they arrive newest first, so the first item is the most recent change and each following item is older.